**New to OpenTelemetry here. I've picked my Claude Code telemetry variables. When do I set them, and how do I know they did anything?**

Set the environment variables first, then run `claude`. To confirm a configuration that exports metrics, start a session and search your backend for the metric `claude_code.session.count`, which Claude Code emits when a session begins. Seeing it means the configuration took effect.

A logs-only setup has a different check: submit a prompt and look for the `claude_code.user_prompt` event. If nothing arrives, run `claude --debug-file <path>` and read the log at that path, where failures from your exporters appear as `[3P telemetry]` errors.